Aisha builds two MCP servers for a sales team. One wraps Gmail's history endpoint, which only answers when asked. The other listens on a WebSocket that reports changes as they happen. Clients of both want updates over an open connection.

Push mode in the MCP Events Extension (SEP-3415, created 2026-10-05, status Final) delivers events on a long-lived `events/stream` request, and its non-normative SDK guidance describes two patterns.

Poll-driven push is the default and the simplest path for the Gmail server. The SDK runs an internal polling loop per subscription, periodically calls the author's check function for changes since a cursor, and writes events to the stream.

Direct emit suits true push sources such as webhooks, WebSocket listeners and change streams. The second server calls `server.emit()` (the Python form), and the SDK routes events to streams with matching subscriptions. Emitting enables real-time push and webhook delivery without an internal polling loop.